The SAP MDK MCP Server plugin, which the Claude marketplace lists for AI-assisted development of SAP Mobile Development Kit (MDK) applications, provides four tools. Its listing names them as follows:

- `mdk-create`
- `mdk-gen`
- `mdk-manage`
- `mdk-docs`

Each of the four tool names begins with the prefix `mdk-`, matching the abbreviation of the SAP Mobile Development Kit.